**`effort` comes back as an object**

`effort` sent as a string when creating or updating a Claude Managed Agents agent is echoed in object form in the response. With this `model` value in the request:

```json
{"id": "claude-opus-5-6", "effort": "high"}
```

the returned `effort` reads:

```json
{"type": "high"}
```

The response's `model` object also fills in the fields that the request omitted, showing their default values.